**I lose hours pasting bits from a pile of browser tabs into a doc whenever I write a brief. Anything that helps with that?**

Claude in Chrome handles web research that ends in a deliverable. It lets Claude read, click and navigate websites in the Chrome browser, so Claude can open ten tabs, pull what is on each one, and turn the material into a brief, with no copy-paste on your side. It also pairs with Claude Cowork in a single conversation: the gathering happens in the browser, and Claude builds the deliverable back in Cowork. Should any of the pages require authentication, sign in to them yourself first, because Claude works only in sessions you have already logged in to.